**`ANTHROPIC_AUTH_TOKEN` overrides the flagged message token**

`ANTHROPIC_AUTH_TOKEN` is one of the environment variables that take precedence over the `flagged_messages:read` access token on Claude Platform. `ANTHROPIC_API_KEY` is another. The CLI and the SDK pick up that token from your CLI sign-in or your Workload Identity Federation settings. Before reading a Safety Case's flagged messages through the Safety Cases API (beta), clear both variables, along with any other variable that overrides the token:

```bash
unset ANTHROPIC_API_KEY ANTHROPIC_AUTH_TOKEN
```